Lorenzo's mods won't load in Claude Code, while a colleague at the next desk runs the same ones without trouble. When Lorenzo checks, the message contains `the rollout switch was saved off by an earlier session`.

That phrase means Claude Code used a value that an earlier session saved, and the value may be out of date. The fix is a refresh, and the steps depend on where the message appeared.

If it came from `claude plugin test`, after `hooks modules are turned off in this process:`, he starts `claude` once to refresh the value and then runs `claude plugin test` again.

If it came as a refusal in a session's debug log, after `hooks modules are turned off for installed plugins in this process:`, he starts Claude Code again.

A message reading `the rollout switch served off` is different: it means Anthropic has turned installed mods off remotely.